Wedding venues email seating charts as PDFs, and an event-planning app wants Claude to say where each table is. Having blocked silent shrinking for photos with `"transformations": {"oversized_image": "error"}`, the developer tries to attach the same line to the PDF.

A `document` block in the Claude Messages API does not accept `transformations`. PDF pages are rasterized, meaning converted to pixel images, on the server at dimensions the developer doesn't control, and coordinates returned for them can't be reliably mapped back onto the page.

The way around it is to rasterize each chart in the app, resize it to fit the model's image limits, and send it as an image block, which does take the field:

```json
{
  "type": "image",
  "source": { "type": "base64", "media_type": "image/png", "data": "..." },
  "transformations": { "oversized_image": "error" }
}
```

An image block nested inside a document's content accepts the field as well, like any other image block.